To save setup time, a developer building a job-listing research agent plans to run it in their everyday browser profile. That profile is logged in to personal email and an online store.

Through the browser use tool, Claude navigates, reads, and interacts with webpages, so the profile's logins matter. For the browser toolset in the Anthropic Python and TypeScript SDKs (beta), the rule is this: before you run a driver against anything but a throwaway browser, use a profile that isn't signed in to any account whose data or actions you wouldn't hand to Claude. A driver is the code you supply to operate the browser.

The test covers both what an account shows and what it can do. The inbox fails on data, and the store fails on actions, so the developer should use a separate profile with neither login. They should also write a URL policy, since without one the SDK checks no URL.